# Decision Guide: Who Will See a Design System After It Moves to Claude?

When a design system moves from standalone Claude Design into Claude, two settings decide its audience: the organization's Organization-wide sharing setting and the design system's own "Published" toggle in the standalone version. What counts is their state at the time of the move. On individual plans nothing is shared, so this guide concerns organizations.

**You want everyone to have your published design systems.** Have Organization-wide sharing on during the move. Most published design systems that aren't private are then shared with the whole organization and show up in each person's design system menu. They remain shared if the setting is later switched off, until someone who manages the design system stops sharing it.

**You want nothing shared broadly.** Have the setting off during the move. Whatever moves arrives shared only with its owner and the people added by name. Switching the setting on afterward does not share it.

**You want broad sharing with one exception.** Turn off "Published" for that design system in the standalone version before it moves. In Claude it will reach only its owner and the people added by name. Changing "Published" after the move has no effect in Claude. Leave the organization's default design system published.

**A design system has moved and isn't shared with everyone, but should be.** An Owner or Primary Owner can share it. If that Owner did not create it, the creator must first open the Share dialog and invite the Owner at the highest access level.